**Code review: a Python handler for Claude Managed Agents tool-use events**

The function under review labels tool-use events from a Claude Managed Agents session, each handled as a Python dict. `evaluated_permission` is the result of the permission check, and `evaluation` names the policy that produced it.

```python
def label(event):
    policy = event["evaluation"]["type"]
    if policy not in ("always_allow", "always_ask", "auto"):
        raise ValueError(policy)
    if event["evaluated_permission"] == "allow":
        return "ran"
    return event["evaluated_permission"]
```

**`evaluation` is assumed to exist.** It is missing in two situations. A call to a tool that the session has not enabled is denied with no policy evaluated, giving `"deny"` and no object. Events recorded before the field was introduced lack it as well, and those are read as `always_allow` when the outcome is `"allow"` and as `always_ask` when it is `"ask"`.

**An unknown policy raises an exception.** A client should tolerate an `evaluation.type` or a `reason_code` that it does not recognize.

**Custom tools are mishandled.** Some `agent.custom_tool_use` events have no `evaluated_permission`, unlike `agent.tool_use` and `agent.mcp_tool_use` events, so direct indexing can fail. On a custom tool event, `"allow"` also does not mean the call ran. It means your application is cleared to run it.

The revision fixes all three:

```python
def label(event):
    outcome = event.get("evaluated_permission")
    evaluation = event.get("evaluation")
    if evaluation is not None:
        policy = evaluation["type"]
    else:
        policy = {"allow": "always_allow", "ask": "always_ask"}.get(outcome)
    if outcome == "allow":
        custom = event["type"] == "agent.custom_tool_use"
        return policy, ("yours to run" if custom else "ran")
    return policy, outcome
```

An unfamiliar policy name now passes through unchanged, and a missing outcome comes back as `None`.